`budget_reached` is a stop reason in Claude Managed Agents (beta). It appears when a session that was created with a `budget` reaches its cap, which is the `max_list_cost` ceiling on what the session consumes priced at public list rates. At that point the session pauses and goes idle, and it issues no new model requests. The cap's amount is in US cents, so a session given `"500"` stops this way on reaching $5.